**We're moving our Claude API app to a different Claude model. I already worked out our caching savings last quarter, so can the same percentage carry over?**

Recalculate it. A read from the prompt cache costs a small fraction of the base input price, but the fraction is set per model, so the one behind your old estimate may not apply to the new model.

Look up the cache-read rate for the exact model on the Pricing page. Then apply it to the spend on input that is shared and byte-stable across requests, which is the part that can form a cached prefix. Leave unique per-request payload out, because it can never cache. The result is a ceiling for planning, and measurement tells you what you actually save.